`GET /anthropic/v1/agents` is the List Agents endpoint for Claude Managed Agents on Amazon Bedrock, and it is part of the beta API. It returns a page of agents in a `data` array. The request goes to the regional Bedrock host `https://bedrock.$AWS_REGION.amazonaws.com`, where `$AWS_REGION` stands for the AWS Region, so the full URL looks like this:

```
https://bedrock.$AWS_REGION.amazonaws.com/anthropic/v1/agents
```